An event organizer is planning a founders' dinner. She needs one running collection of businesses worth inviting and another of individual guests, and she wants to add to both and review them as planning goes on.

Harmonic, a listing in the Claude marketplace on claude.com, lets users create and manage lists of companies and people. It has three tools for each kind of list.

For companies:

```
create_company_list
add_companies_to_list
get_company_list_entries
```

For people:

```
create_people_list
add_people_to_list
get_people_list_entries
```

The two sets mirror each other, with a create tool, an add tool and a get-entries tool on each side. Her businesses belong with the company tools and her guests with the people tools. She gets access by adding Harmonic to Claude from claude.com/marketplace/plugins/harmonic.